**I skimmed the Claude Cookbook's async multi-agent orchestration recipe expecting agents that do research or write code. Did I miss the actual task?**

You didn't miss anything. That Python recipe has no domain task on purpose. It contains only the messaging and subagent mechanics, meaning how agents send messages, wait for them and get spawned. With no real work in the way, you can see exactly which tools fire and in what order: each tool call and each message delivery is printed live, and a summary trace prints at the end. Once you understand that flow, the intended next step is to drop in your own tools and your own task on top of the same structure.